A cloud administrator, Farid, runs his company's Claude Code installations on Bedrock and points them at a custom address with an environment variable. On an older version, he noticed that two kinds of request, counting tokens and listing inference profiles, did not follow the address he had set.

The variable is `ANTHROPIC_BEDROCK_BASE_URL`, which holds the base URL for Bedrock. Claude Code 2.0.71, released December 16, 2025, reported that this environment variable was now respected for token counting and for inference profile listing. The change concerned Bedrock setups. Farid's fix is to get his machines onto 2.0.71 or later and keep `ANTHROPIC_BEDROCK_BASE_URL` set in the environment. He can verify each machine's installed version with this command:

```
claude --version
```